**Retrieving one organization member with the Claude API**

The Claude API has an endpoint named Get User for looking up a single member of an organization. It belongs to the beta organization part of the API and is called with the GET method at `/v1/organizations/users/{user_id}`.

The braces in that path mark a path parameter, meaning a value written into the URL itself. Get User has exactly one: `user_id`, a string that holds the ID of the User to retrieve. Because the lookup is keyed on this ID, the caller has to know it before making the request, and each call concerns one person.

What comes back is an object of type `BetaOrganizationUser`, whose name carries the same beta label as the endpoint. Anthropic's example of a successful call, one with HTTP status 200, shows a flat JSON object with six fields:

- `id`
- `added_at`
- `email`
- `name`
- `role`
- `type`

Suppose a developer has a user ID stored in an internal tool and wants to display who it belongs to. Placing that ID in the path and sending the GET request yields the member's record, and in the example response that record pairs the `id` with a `name` of "Jane Doe" and an `email` of "user@example.com". The same object carries the `role` and `added_at` values, so one request gives the tool all of these fields for that member.